**My Claude Code skill has grown and now needs its own hooks and an MCP server. Can I get that without relocating it?**

You can turn the skill folder itself into a plugin. Add a `.claude-plugin/plugin.json` file to a personal or project skill folder:

```text
~/.claude/skills/deploy/SKILL.md
~/.claude/skills/deploy/.claude-plugin/plugin.json
```

Claude Code can then load the folder as a plugin named `<name>@skills-dir`, with its own agents, hooks, and MCP servers. Two conditions apply. For a folder in a project's `.claude/skills/`, you must accept the workspace trust dialog first. In both the personal location (`~/.claude/skills/`) and the project location, it works only if your administrator hasn't blocked skills-directory plugins.